**Briefing: The Botreeve plugin for Claude**

Botreeve is a plugin in the Claude plugin marketplace, listed at claude.com/marketplace/plugins/botreeve. The plugin's title is capitalized as Botreeve, while the listing writes botreeve in lowercase when it refers to the groups and the connector. Its description opens with the words "botreeve in Claude", which state the plugin's purpose of bringing botreeve into Claude.

**How it connects.** The listing names one route for everything the plugin does, the botreeve MCP connector. That connector is the link between Claude and botreeve.

**Claude's role.** According to the listing, Claude joins a botreeve group as a bot.

**What the listing says Claude can do:**

- Messages: Claude can post messages to the group and read the group's messages.
- Questions: Claude can answer questions.
- Polls, notes and to-do lists: Claude can run all three.
- Other bots: Claude can ask other bots.

Two of these abilities point in opposite directions. Claude answers questions in one case, and in the other it is the one asking, with other bots as the ones being asked. Messaging is also two-way, since the listing covers both posting and reading.

These capabilities are the claims of the Botreeve marketplace listing.